**Keeping certain sites out of web search results**

Some hosts, such as an advertising domain, can be kept out of the search results that a Managed Agents agent on Amazon Bedrock receives. Once a domain is listed, neither that host nor any of its subdomains ever appears in a result. The Anthropic Terraform provider exposes this in the `anthropic_beta_bedrock_agent` resource as `web_search.blocked_domains`, a list of strings. Blocking and allowing are mutually exclusive, so `allowed_domains` has to be left out of the same config.

```terraform
web_search = {
  enabled         = true
  blocked_domains = ["ads.example.com", "example.org"]
}
```